Two packages go into a PHP project that will call Claude in Microsoft Foundry, and a single Composer command adds them: `composer require "anthropic-ai/sdk" "guzzlehttp/guzzle:^7"`. Ruby projects have a different point to watch. Under Microsoft Entra ID authentication the client receives a token provider, and Anthropic's example provider depends on an installed Azure CLI as the source of its tokens. The Ruby SDK itself is the `anthropic` gem, added with Bundler:

```bash
bundle add anthropic
```